An administrator at a software company is writing an internal FAQ about Claude's automatic model selection. His draft says that the requests used to choose a model are always gone after 28 days and that they appear in the organization's data export.

Both lines need fixing. Auto, the model router in unified Claude (beta, Enterprise plan), picks a model by having a Claude model read part of a chat's opening message. Anthropic normally keeps each of these routing requests and its answer for 28 days. It keeps a request longer if it is flagged for safety, if it is under a legal hold, or if the organization's agreement with Anthropic sets a longer period. The requests aren't currently part of data exports. He can add one more accurate line: the same terms that cover the organization's chats apply to these requests.